**Q: What cutoff does the scvi-tools skill use when splitting scANVI predictions into confident and unconfident cells? And which side does a cell exactly at the cutoff land on?**

The confidence filtering example uses 0.7, and a cell scoring exactly 0.7 counts as high confidence. This example comes from the label transfer reference of the scvi-tools skill, in the bio-research plugin of Anthropic's knowledge-work-plugins repository. Query cells whose `prediction_score` is at least 0.7 go into the high confidence group, those below 0.7 go into the low confidence group, and the count and percentage of each are printed:

```python
confidence_threshold = 0.7

high_conf = adata_query[adata_query.obs['prediction_score'] >= confidence_threshold].copy()
low_conf = adata_query[adata_query.obs['prediction_score'] < confidence_threshold].copy()

print(f"High confidence: {len(high_conf)} ({len(high_conf)/len(adata_query)*100:.1f}%)")
print(f"Low confidence: {len(low_conf)} ({len(low_conf)/len(adata_query)*100:.1f}%)")
```